A developer at a museum likes an example that produces several marketing descriptions of a water bottle, and she wants exhibit texts for different visitors instead. Pasting in an exhibit brief gives her sales copy about a fossil.

The example is the Claude Cookbook's orchestrator-workers recipe (Python, December 19, 2024), in which an orchestrator LLM decides the subtasks and worker LLMs carry them out. The recipe recommends three changes when adapting it to another use case:

- Modify the orchestrator prompt so that it guides task decomposition for the domain, here exhibit writing.
- Adjust the worker prompts to give domain-specific instructions.
- Add context parameters relevant to the application.

Each worker receives the original task, its subtask type and description, and any additional context provided, so the details she adds about the exhibit reach every worker.